**What does a 409 `skill_name_taken` mean on a plugin upload?**

*I added a skill to a plugin in our Claude Enterprise library marketplace and the upload was refused. I can't find a skill with that name anywhere in the Plugins API.*

The clash is with a skill that this API doesn't show. When a Plugin is in the organization's library marketplace, Create Plugin Version (`POST /v1/organizations/plugins/{plugin_id}/versions`) in the Claude Plugins API refuses any version that adds a skill named the same as an organization skill that the API does not list. The response is HTTP 409 with `error_code` `skill_name_taken`, and `details.skill_name` holds the conflicting name. Read that field to see which skill in your upload collided.